Tool runner support is absent from the Claude API's Rust SDK. In the Python, TypeScript, C#, Go, Java, PHP and Ruby SDKs, the tool runner is a beta helper that runs tools when Claude calls them, handles the request/response cycle and manages conversation state. Rust programs use the manual tool-use loop instead, in which the application handles tool calls, tool results and conversation management in its own code.